**Q: We're the only Claude organization in our Enterprise Grid. I figured people from workspaces we never paired can't get Claude Tag to do anything in shared channels. True?**

Not necessarily. In a Grid channel shared between your paired workspace and an unpaired one (a workspace not paired to any Claude organization), Claude Tag checks the sender's workspaces before acting. When no other Claude organization is paired in the Grid, it acts on requests from members of your paired workspaces.

It also acts for people who belong only to unpaired workspaces, if the app has been added to their workspace and Slack reports a home workspace for them, meaning the workspace Slack lists on their account. To narrow this, restrict who can use Claude on the **Slack** page's **Advanced** tab.